**How to shape a backend for Zoom Scribe fast mode**

Fast mode is the synchronous way to transcribe a file with Zoom AI Services Scribe. These steps follow the Scribe troubleshooting guide ("Common Drift and Breaks") in the partner-built Zoom plugin of the anthropics/knowledge-work-plugins repository.

**Step 1: Recognize the two request shapes.** The guide points out that the docs show JSON with a `file` URL, while the official quickstart also proxies a multipart upload and forwards a `FormData` request. A mismatch between shapes shows up as a browser request that stays pending for a long time, followed eventually by a backend timeout or an empty upstream reply.

**Step 2: Give each service boundary one model.**

- The client uploads to your backend as multipart.
- The backend upload proxy sends `multipart/form-data` to `/aiservices/scribe/transcribe`.
- A backend URL-based submit sends a JSON body with a `file` URL.

The guide's preferred fix is to keep uploaded files and URL-based files on two separate request paths, not to force both through one JSON shape.

**Step 3: Know the API limits.** The guide lists the current fast-mode limits as a maximum file size of `100 MB` and a maximum duration of `2 hours`.

**Step 4: Check the reverse proxy.** If fast mode returns `413 Request Entity Too Large`, the likely cause is a reverse proxy that rejected the upload before the request reached your app. Where nginx fronts the app, raise `client_max_body_size` so that it matches or exceeds your server-side upload limit.